Saving or creating a workspace with your bucket is the action that turns Anthropic Human Review off under Enterprise Frontier Safeguards (EFS, beta) on Claude Models on Google Cloud (Anthropic managed). With EFS that review is always off. After the change takes effect, a small, specialized team at Anthropic no longer reviews the workspace's new prompts and responses, and your team reviews Safety Cases. The 7 days to respond start when Anthropic sends a Safety Case, so monitor your bucket.